Every term, a coding bootcamp's teaching assistant walks thirty students through typing in the address of the class server, and every term several of them mistype it. Gideon, who manages the classroom laptops, wants the server to be there already.

Claude Desktop on 3P (third-party) has a managed key for this: `sshConfigs` ("SSH connections"), an object array available since version 2.42304.0. Its connections are offered to everyone in the environment menu of Code, the app's coding surface. In Code, students can select them but cannot edit or remove them, and they can still add connections of their own.

Gideon must also put the class server in `sshHostAllowlist`, the key that turns on SSH sessions for named hosts. Every connection is still checked against that list, and while it allows no host, Code offers none of the `sshConfigs` connections.